Rafael's event-planning app keeps a table linking each wedding to its saved notes, and he uses the document's location as the key. When a colleague reorganizes `/drafts/kim-wedding.md` into `/confirmed/kim-wedding.md`, his links point at the old location.

The better key is the memory's `id`. In a Claude API memory store (beta), a memory is a text document at a path, and its unique `id`, a value starting with `mem_`, stays the same when the path changes. It is also the value to pass when retrieving, updating or deleting that memory.

Rafael changes his code so that, after calling `POST /v1/memory_stores/{memory_store_id}/memories`, it saves the `id` from the response:

```json
{"type": "memory", "id": "mem_...", "path": "/drafts/kim-wedding.md"}
```

His table now stores the `mem_...` value, and it continues to identify the notes after any move.